# Questions and Answers: Presenting Program Impact with the Claude App

**Can Claude do more with our statistics than a static spreadsheet does?**
Yes. Claude analyzes patterns in the data and uses file creation tools to produce charts, infographics, dashboards, trend analyses and impact visualizations that are ready to present. Claude Academy's "Visualize program data" use case frames this as an alternative to handing stakeholders a spreadsheet of numbers. Working Excel dashboards require code execution and file creation to be enabled in settings.

**What kinds of charts would a slide deck contain?**
In Claude Academy's example for a health nonprofit, knowledge gains by program are drawn as a clustered column chart, participation across quarters as a line chart and satisfaction rankings as a horizontal bar chart. The deck also has an overview, a showcase of top performers and a slide with key insights and recommendations.

**How do we give Claude background that is not in the data file?**
Enable the Google Drive integration, which supplies Claude with information beyond the raw data. The (+) button in the chat bar lets you browse for files with additional material to include.

**How can we show our results against the wider sector?**
Ask Claude to use Research mode to find benchmarks for your key metrics, then have them added to the charts. For example:

```
Use Research mode to find nonprofit sector benchmarks for donor
retention rates, average gift sizes and program satisfaction
scores. Then add these benchmarks as reference lines on our
existing charts.
```